Someone who keeps documents on a European file sharing and collaboration platform and wants to work with them in plain language through Claude can use the connector for Voltn, which appears in the Claude marketplace. Its listing describes searching, reading, organizing and sharing files from Claude through what it calls secure access to the person's Voltn space. Each user's own permissions apply, and a full audit trail is kept, the listing states.